**Q: A teammate added a helper that strips `billing_policy` from every payload before we check its size with the Claude API's token counter. Is that step actually needed?**

It isn't, as long as the request carries the right beta header. `billing_policy` is the request field used by Linked billing, the beta feature that lets a customer's Claude organization pay for usage in your product. The token counting endpoint, `/v1/messages/count_tokens`, accepts that field when the request has the `user-profiles-billing-2026-10-01` beta header. The endpoint then ignores the field.

You can drop the helper and leave `billing_policy` in place when you count tokens. Check that the token counting call sends the header too, because acceptance of the field depends on it.